A Model Context Protocol (MCP) server on version 2026-07-28 can ask for a form answer and a sampled message at the same time. It places an `elicitation/create` request in `"form"` mode and a `sampling/createMessage` request side by side, each under a key the server assigns:

```json
{"github_login": {"method": "elicitation/create", "params": {"mode": "form", "message": "Please provide your GitHub username", "requestedSchema": {"type": "object", "properties": {"name": {"type": "string"}}, "required": ["name"]}}}, "capital_of_france": {"method": "sampling/createMessage", "params": {"messages": [{"role": "user", "content": {"type": "text", "text": "What is the capital of France?"}}], "maxTokens": 100}}}
```

The client must fulfill both entries. A combined map like this one is an `InputRequests` value.